A form that collects agent definitions for the Claude Managed Agents beta can check lengths before calling CreateAgent. The 256-character ceiling, with a minimum of 1, belongs to the required `name`. The optional `description` stops at 2048 characters. The largest allowance, 100,000 characters, is for the optional `system` prompt. Two smaller numbers, 64 for each key and 512 for each value, apply to `metadata`, which also accepts no more than 16 pairs.